Ten thousand product descriptions that need tagging sometime this week are not time-sensitive, and the cost-saving route for such work on the Claude API is the Batch API. Handing the same job to Claude Managed Agents would forfeit that discount. Its sessions are stateful and interactive, which leaves them without any batch mode, so their tokens never qualify for the Batch API discount however relaxed the deadline is.